**Authentication for Create Service Account (Claude API, beta)**

The Create Service Account endpoint, `POST /v1/organizations/service_accounts`, requires an OAuth access token with the `org:admin` scope. There are two ways to get that token. One is to log in with the scope:

```bash
ant auth login --scope org:admin
```

The other is a workload identity federation rule. Admin API keys are not accepted by this beta endpoint. When the account being created has the `admin` role, an interactive credential (a user OAuth token or a Console session) may be needed.